Each time executive assistant Bertrand asks Claude to check his manager's schedule, a prompt appears and waits for his go-ahead. He makes the same lookup a dozen times a day and wants it to stop interrupting him, though he would like a way back if he changes his mind.

The prompt comes from his calendar connector, which links Claude to the calendar service and gives Claude tools, meaning actions it can take there. Claude can ask for approval before it uses one of those tools. **Allow once** lets Claude continue. **Always allow** skips the prompt for that tool from then on. Bertrand selects **Always allow** for the calendar lookup, a choice that covers that particular tool. He can change it later under **Tool permissions** on the connector's page, reached from https://claude.ai/customize/connectors/yours.